Running an unchanged Claude API setup against itself shows how much of a gap in speed or in quality is only noise. Two side-by-side runs of today's setup over one set of eval tasks give that measurement, and it has to come first because the decision rules for judging latency changes need its numbers. No proposed change is included at this point. In a measured latency search, this opening step is called the baseline run.